**We buy through Microsoft Foundry and another team uses Google Cloud. Can both of us set a fixed thinking budget for Claude?**

Both teams can. Extended thinking, the mode that sets thinking type `"enabled"` with `budget_tokens`, is available on Microsoft Foundry and on Claude Models on Google Cloud, in both the Anthropic managed and the Google managed form. It's also offered on the Claude API, on Amazon Bedrock (`bedrock-runtime` included) and on Claude Platform on AWS. The model matters as well as the platform: Claude Mythos Preview, Claude Opus 4.6, Claude Sonnet 4.6, Claude Opus 4.5 and Claude Haiku 4.5 support it. Extended thinking is deprecated, so use it where adaptive thinking isn't available.